Pods that restart frequently should be inspected for liveness probe failures or OOMKilled, and the remedy is adjusting health checks or increasing memory:

```bash
kubectl get pods
kubectl logs <name>
```

High memory usage shows up as pods close to their memory limit, fixed by raising limits or optimizing the application:

```bash
kubectl top pods
```

The troubleshooting guide giving these steps is part of the Kubernetes Operations example skill, found in the enterprise-devops sample plugin of plugin-dev in anthropics/claude-plugins-official.